The Claude Enterprise seat migration converts Standard and Premium seats to usage-based Claude Enterprise seats in place. Admins therefore do not need to reissue seats. No invites have to be re-sent, and seats do not have to be manually removed and added again. Admins are still advised to verify seat counts and user assignments once the conversion has happened.